For as long as 90 seconds after its heartbeats begin failing, a self-hosted Agent Proxy in Claude Code may still report itself ready with a 200. That status first appears when Anthropic accepts one of the proxy's heartbeats, so a single 200 doesn't prove that heartbeats are succeeding at this moment. The check in question is the readiness endpoint, reached from the proxy's machine with `curl http://127.0.0.1:8081/readyz`.